How far a loop over a Claude API list response reaches in the Anthropic PHP SDK depends on the method you call on the page. When the items on the current page are all you want, call `$page->getItems()`. When you want the current page plus every later one, and accept the extra network requests needed to fetch them, call `$page->pagingEachItem()`.

```php
$client = new Client();
$page = $client->beta->messages->batches->list(limit: 20);

// current page only
foreach ($page->getItems() as $item) {
    echo $item->id, PHP_EOL;
}

// current page and all pages after it
foreach ($page->pagingEachItem() as $item) {
    echo $item->id, PHP_EOL;
}
```